`make openshell-settings`, `make image` and three long-running targets bring up the `openshell-policy/` demo in anthropics/claude-quickstarts. The first applies gateway settings, with proposals on and auto-approval off. The second builds the `openshell/` image and this demo's image on top of it. Each of these then gets its own terminal:

```
make dispatcher
make reviewer
make audit
```

A healthy dispatcher's output ends with `polling env=env_...`, while the reviewer and the audit collector print one line and wait. If `make audit` is not running against the same gateway, `make demo` stops at `no audit log for sesn_...`.